GitHub repository skills are an alternative to uploaded skills in Claude Managed Agents, the product in which a stored agent configuration is run through sessions that each get their own container. With this option the skills live in the codebase. Discovery happens once the session starts, and the location searched is the `.claude/skills` directory at the root of the repository. The path and the timing are both part of the rule: root-level `.claude/skills`, found at session start.